**`builtinToolPolicy` and approval prompts in Chat**

`builtinToolPolicy` is where a third-party (3P) deployment of Claude Desktop can keep the per-step approval prompt in Chat and Cowork, by adding this entry:

```
"Bash": "ask"
```

The entry matters because v2.110.0 (2026-09-15) changed Chat to match Cowork. Chat stopped asking for approval when Claude hands back a file it produced. With advanced file analysis on (`chatAdvancedFileAnalysisEnabled`), it also stopped asking at each step of analyzing an attached file. Connector actions still asked.